Several checkpoints stay in your hands when Claude Code writes the code that attributes Claude API requests to end customers. You approve a plan before any file changes, you're asked before test API requests go out, and an engineer should review the new code. That code stays silent about user profile IDs until you enable the setting the final report names. To start, prepare the organization and credentials, run `claude update`, open the repository that builds your requests, and enter the bundled Claude API skill's subcommand:

```text
/claude-api user-profiles
```